**Q: My first Claude Managed Agents run just finished. How do I tidy up the session and environment I created in Python?**

Wait for the session to reach idle status, then archive the session, then archive the environment. Both archive calls take the resource's ID and the `managed-agents-2026-04-01` beta header. One way to wait is to poll `sessions.retrieve` with a deadline:

```python
import time

BETAS = ["managed-agents-2026-04-01"]

deadline = time.monotonic() + 60
session = client.beta.sessions.retrieve(session.id, betas=BETAS)
while session.status != "idle" and time.monotonic() < deadline:
    time.sleep(1)
    session = client.beta.sessions.retrieve(session.id, betas=BETAS)

if session.status == "idle":
    client.beta.sessions.archive(session.id, betas=BETAS)
    client.beta.environments.archive(env.id, betas=BETAS)
```

Here `session` and `env` are the objects returned by `client.beta.sessions.create` and `client.beta.environments.create`.